Knowing that a chat was created is different from knowing what was said in it, and only the first kind of information appears in the event log of the Compliance API, called the Activity Feed. The gap is wider for Claude Console workloads and for Claude API traffic that authenticates with an API key. The only message content available from those workloads is a flagged message returned by the Safety Cases API.